A product manager testing a chat feature is worried about first impressions: if every new conversation needs a fresh container, users might stare at a blank screen before the first word appears.

The Kubernetes tier of the Claude Agent SDK hosting cookbook (anthropics/claude-cookbooks) notes that pods take 10–30 seconds to start, counting image pull and container boot. Its answer is a standby pool. The gateway, which manages the agent pods, pre-warms a configurable number of standby pods so a new session can claim one instantly instead of waiting. After a pod is claimed, the pool replenishes in the background. The size is set by `STANDBY_POOL_SIZE` in the `agent-config` ConfigMap. To watch `agent-standby-*` pods appear and one flip to active on a request:

```bash
kubectl -n claude-agent get pods -w
```